Custom code that uses a setup token to call Anthropic's certificate API for an MCP tunnel in Claude Enterprise needs an `anthropic-beta` header with the value `mcp-tunnels-2026-06-22`:

```
anthropic-beta: mcp-tunnels-2026-06-22
```

Sending it is required for such calls. The tunnel stack's setup component takes the same route when it adds its certificate authority (CA) to the tunnel. This beta interface is named the tunnel certificate API.